The symptom of mid-run grader drift is immobility, not a spike. While hill-climbing a Claude-powered app on a fixed eval, a subtly wrong rubric or a stale canonical answer does not produce an implausible jump in score. It produces a feature that won't move no matter what content is added. The threshold for acting is three rounds: when one failure bucket has resisted three rounds of content that looks correct, its rubric should be re-read before round four is written.